Newsletters, launches, ecommerce and transactional messages are the four kinds of email that one Claude marketplace plugin says it covers. Its stated job is building HTML templates for those emails, and it describes the templates as both responsive and reusable. The plugin appears in the marketplace under the name Email Template Design – Automations.app.